A slide-deck generator on Claude Opus 4.5 defines five tools of its own, but only the one that composes slide text depends on finely streamed input. Until now a single request header switched that on. The developer preparing the move to Claude Opus 5.6 asks what happens to it.

That header is `fine-grained-tool-streaming-2025-05-14`. For Messages API code migrating from Claude Opus 4.5 or Claude Opus 4.1 to Claude Opus 5.6, it is replaced by a setting on the tool. Remove the header, then add this field to each user-defined tool that needs fine-grained streaming:

```json
"eager_input_streaming": true
```

In the slide generator, the slide-text tool gets the field, and the other four don't need it. If the request then uses no beta feature, it goes through the SDK's standard Messages method.